**Would the owner's button be stronger?**

After a script logs an engineer out, a fishing-gear retailer's team sees that a coding job of hers is still active on the company's own servers. Someone suggests having an owner repeat the logout by hand in claude.ai, hoping that the manual route does more.

It doesn't. The Claude Enterprise Admin API member sign-out (`POST /v1/organizations/users/{user_id}/sign_out`, in beta) and the **Sign out everywhere** action on the Members page both leave Claude Code cloud sessions running. That applies to sessions on Anthropic's infrastructure and to those in the organization's self-hosted environments. The person's routines that run on a schedule or on GitHub events also keep starting new sessions.

An error in the job's output isn't proof that it stopped. Work that's in progress when the request is sent, or that starts soon after, can fail while the session itself continues.